**Saving a skill's test cases before assertions exist**

Prompts come first and assertions come later when test cases for a skill are recorded. The assertions (checks on what a run produces) are drafted in the next step, while the test runs are under way, so an initial entry has no `assertions` field:

```json
{
  "id": 1,
  "prompt": "User's task prompt",
  "expected_output": "Description of expected result",
  "files": []
}
```

Such entries go in an `evals` array next to a top-level `skill_name`. The skill-creator skill in the anthropics/claude-plugins-official repository keeps them in `evals/evals.json` and points to `references/schemas.md` for the complete schema, which covers `assertions` too.